Thinking that runs past the budget a developer set, or stops before reaching it, is expected behavior with extended thinking on Claude Platform. Nothing is enforced at the point where the budget is used up. A developer who needs a hard limit gets it from `max_tokens`. The unenforced value is `budget_tokens`, which belongs to the deprecated `"enabled"` thinking type.